**Q: Legal wants to know which terms cover the OAuth piece of Linked billing, and engineering wants to know if the endpoints are frozen. Answers?**

For legal: Linked billing apps use Claude Platform OAuth, which is a Beta Service. That means prerelease software, provided under your agreement with Anthropic (the Commercial Terms of Service, for example) together with the Service Specific Terms.

For engineering: nothing is frozen. Endpoints, parameters, and behavior can all change while the beta runs, and the service might not be suitable for production use. Weigh that warning before you let customers pay for Claude usage in your product through their own Claude organizations.